`error.details.error_code` determines how to treat a 503 from a Compliance API project or file delete in the new projects experience. If the response has no error code, the delete might have run in part or in full, so retry it the way you would after a timeout. Two codes take a 503 out of ordinary backoff retries: `deletion_not_run`, when it comes with `x-should-retry: false`, and `organization_data_location_unknown`.